**Huge prompt, tiny `input_tokens`. Did Claude drop my document?**

*After I turned on prompt caching, `response.usage.input_tokens` fell sharply on repeat calls. I assumed that field was the whole prompt size.*

It covers only part of the prompt. In a Claude API response, `input_tokens` counts the uncached tokens, which are billed at full cost. Tokens that were served from the prompt cache are reported in their own field, so look there for your document. In TypeScript:

```typescript
console.log(response.usage.input_tokens);            // uncached, full cost
console.log(response.usage.cache_read_input_tokens); // served from cache
```

A large second number on a repeat call means the cached prefix was reused. Those cache reads cost less than uncached input, and the price differs by model, so use the rate for the specific Claude model you call.